Missing files, ambiguous replacements, replacements that match nothing and permission problems are all reported to Claude in the same shape. With the Claude API's text editor tool (`str_replace_based_edit_tool`), the application answers a failed command by sending a message with the role `user`. Inside it are the ID of Claude's `tool_use` call, copied into `tool_use_id`, a readable explanation in `content`, and the flag `is_error` set to `true`. Together these fields form an error `tool_result`.

```json
{
  "role": "user",
  "content": [
    {
      "type": "tool_result",
      "tool_use_id": "toolu_01A09q90qw90lq917835lq9",
      "content": "Error: Permission denied. Cannot write to file.",
      "is_error": true
    }
  ]
}
```